**If my problem turns out to have an easy fix, will the scientific-problem-selection skill still suggest other ways around it?**

It is written to do so. For troubleshooting a current project, the skill gives Claude this instruction: "Always include workarounds that might be useful whether or not the problem can be fixed easily." A scientist who shares a problem under the "Troubleshoot a Problem" option should therefore be offered potentially useful workarounds in both cases, when the repair is simple and when it is hard. The skill belongs to the bio-research plugin in Anthropic's anthropics/knowledge-work-plugins GitHub repository and helps scientists with problem choice, stalled projects and research strategy.